After an AWS 403 or an Amazon Bedrock 401, expiry is worth ruling out first: use the configured `awsAuthRefresh` command if the message names one, or else renew your own SSO sign-in, access keys, API key, or proxy token. With fresh credentials, look next at authorization, meaning the IAM permissions on the identity in use and whether the chosen model is enabled in your account and region. `aws sts get-caller-identity` reveals that identity. This routine addresses Claude Code's `AWS authentication failed` error, except when the launching app manages the credential, where you retry or ask your administrator.